**Deciding whether to keep fixing or start testing**

A product manager is building a Claude Code plugin for an afternoon demo. Time is short, and she wants to decide for herself whether leftover problems get fixed first.

The `/plugin-dev:create-plugin` command in the plugin-dev plugin puts that decision to her at the end of Phase 6, Validation & Quality Check. Claude first presents its findings: a summary of validation results, any remaining issues, and an overall quality assessment. It then asks this question, with the counts filled in:

"Validation complete. Issues found: [count critical], [count warnings]. Would you like me to fix them now, or proceed to testing?"

Critical issues and warnings are counted separately, so she can see how many of each there are. She can have Claude fix them or move on to Phase 7, Testing & Verification.